Between one Messages API call and the next, an automated tool loop hands control to your code. A request goes out carrying the current state, the response message comes back, and your loop body receives it. While the body runs, you can examine what Claude said and optionally alter the state that the next request will use. When the body finishes, a check follows: did the message history get modified? This request, yield, run, check sequence is the per-iteration lifecycle of the tool runner, a beta feature of the Claude SDKs.